Does self-hosting change both data handling results for Claude Managed Agents, or just one? Just one. Self-hosted Managed Agents under Legacy ZDR is the exception to the zero data retention (ZDR) rule only, and HIPAA ineligibility continues to cover all sub-features. Outside that exception, the beta product and its webhooks, which report major events without polling, carry the same status under ZDR and under HIPAA: "Not eligible".